A small-business owner reviews her investments at the end of each month. She wants to see which accounts she has, how much is in them, what she holds, what she ordered and how the portfolio has moved. Before adding anything to Claude, she checks whether the pieces are there.

The Clear Street plugin in the Claude marketplace lists account tools for each part of that review. They are `list_accounts`, `get_account_balances`, `get_account_positions`, `get_orders`, `get_order_by_id` and `get_portfolio_history`. The names line up with her checklist: accounts, balances, positions, orders as a set or one order by its ID, and portfolio history. These match the listing's statement that Clear Street MCP gives access to Clear Street account information such as balances, positions, orders, trades and portfolio history.